A real-estate listing enricher makes asynchronous calls to Claude to write neighborhood blurbs. Its developer has finished moving the code to the `anthropic` Python SDK 1.x and is comparing the laptop's installed packages with the updated manifest. One leftover from the 0.x setup stands out: `httpx-aiohttp`.

That package is dropped as part of the upgrade to 1.x, the release in which the SDK's HTTP layer moved from `httpx` to its maintained fork `httpx2`. The developer deletes it from the dependency manifest, regenerates the lockfile, and clears it from any environment where it is still installed:

```bash
pip uninstall httpx-aiohttp
```

When someone else will complete the installation, for example a teammate who rebuilds the deployment environment, the upgrade notes should list this command alongside the install or lock command. The step is relevant only to projects that had `httpx-aiohttp` in the first place.